**Verifying that all 300 contracts were really read**

After a workflow run reviews 300 contracts in Claude Managed Agents (beta), the final result alone can't prove that every agent succeeded. The run executes a program that puts each agent in its own thread, and the evidence of failures lies in those threads' events, so read them one by one. A thread that failed, or was never created, produces `program_error` only if the program lets it end the run. In other cases the result can still be `{"type": "completed"}`.